# Safe and Unsafe Practice in Zoom Meeting SDK Authorization: A Comparison

Users joining a meeting through the Zoom Meeting SDK are authenticated with JWT (JSON Web Token) signatures. The Zoom plugin in Anthropic's `knowledge-work-plugins` GitHub repository carries a Meeting SDK authorization reference whose security guidelines set three recommended practices against three to avoid.

| Question | Do | Don't |
|---|---|---|
| Where is the signature made? | Generate signatures server-side | Expose SDK Secret in client code |
| How long does it last? | Use short expiry times | Use long-lived tokens |
| Who receives one? | Validate user before generating | Generate for unauthenticated users |

**Location.** Server-side generation is stated as a requirement: signatures must be generated on the server in order to protect the SDK Secret.

**Lifetime.** A short expiry has to coexist with a rule about two of the token's claims, the issued-at timestamp `iat` and the expiration timestamp `exp`. As the reference describes it, Zoom requires that `exp - iat >= 2 hours`. One way to meet that would be to push `exp` 2 hours into the future, which yields a longer-lived token. The reference goes the other way and sets `iat` 2 hours in the past, so that `exp` can sit just 10 seconds after generation and the 2-hour gap still holds. Its reasoning for why 10 seconds is enough rests on timing: the token is created immediately before joining.

**Recipient.** Validation of the user comes first and generation comes second, so an unauthenticated user should not be issued a signature.